# Briefing for rule owners: what file checks give you

To: people who write policy for our Inference hooks AI security server (the HTTPS service that sends Anthropic allow or deny verdicts for our Claude Enterprise organization)

File checks are a beta feature. When **Check files** is on and a member uploads a file that a check covers, Anthropic sends a file frame and our one verdict settles that upload. The frame arrives before the file is stored and before Claude sees it. An organization without **Check files** receives none, and pressing **Test connection** does not produce one.

You can recognize the frame by `type` being `"file"`. It has a `file` object, lacks `messages` and `model`, and shares its endpoint, headers and signature with the other frames.

**Labels arrive even without the file.** With **Send file content** off, part of the `file` object can look like this:

```json
{
  "sensitivity_labels": {
    "type": "found",
    "labels": [
      {
        "type": "mip",
        "label_id": "33333333-3333-3333-3333-333333333333",
        "entra_tenant_id": "44444444-4444-4444-4444-444444444444"
      }
    ]
  },
  "content": { "type": "not_sent", "reason": "not_enabled" }
}
```

Both objects are in every file frame. `content` holds the file or the reason it was withheld, and `sensitivity_labels` reports what Anthropic found when it looked for labels.

**Two proposals we will reject:**

1. *Rules keyed on `session_id`.* The value is whatever conversation identifier the app sent, or `null` with no session. It doesn't prove that the conversation exists or that the uploader owns it.
2. *Rules on the tail of a file name,* such as names ending in `-final` before `.docx`. A long `file_name` can be cut, usually with the extension kept, so those last characters may be gone. The name is also just what the caller gave, or a replacement set by the upload route.